A documentary distributor needs subtitles translated for a back catalog of films, and the delivery date is a month off. Every Claude API request repeats a long style guide, which the developer already serves from the prompt cache. She assumes that any bulk discount would skip the cached part.

It doesn't. The Batch API takes 50% off every token of a request, and cached tokens are included. The price of that discount is timing: results can come back at any point within 24 hours, which a month-long deadline absorbs easily.

Batching stacks with most other cost levers on Claude Platform, prompt caching among them. There are three exceptions. It does not combine with fast mode, message threads, or Claude Managed Agents sessions. If part of the subtitle pipeline uses one of those, that part cannot be batched, and only the remaining requests get the discount.